An administrator wondering where to generate a Compliance Access Key or Admin API key may not need one. Two platforms replace those keys with their own credentials and base URL for reading the Compliance API Activity Feed and calling the Safety Cases API. One is Claude Models on Google Cloud (Anthropic managed), where the workspace is left off the base URL. The other is Claude Platform on AWS, where the platform's base URL and credentials are used.